A workplace team that wants Claude to help with stack planning or scenario planning in Robin needs Robin's planning permissions, since both features are offered to teams that hold them. Together the two make up workplace planning, one of the two areas handled by Claude's connection to the Robin workplace platform. Desk booking is the other area. Both come through the marketplace integration called Robin (Workplace).